**Our support group in Claude Enterprise has three times the headcount of finance, so its group cap should be three times bigger since they all share it, right?**

No. A Claude Enterprise group cap is not a pooled budget that the group draws down together, and it is not necessarily proportional to headcount. It is a per-member limit that each person in the group inherits, and it answers the question "how much does one member of this group typically need?"

Size the support cap to what a typical support member uses, and the finance cap to a typical finance member. Group caps are how you scale spend limits: group membership assigns the number, so you don't set caps one member at a time.